**Q: A colleague told me the QuickDesign CLI can kick off a generation, wait for it and download the file all in one go. Is that right, and which models does it cover?**

Your colleague is right. With @quickdesign/cli, a single command starts the generation job, polls it and saves the result to disk. The README's examples do this with `--wait` and an output path given to `-o`:

```bash
quickdesign image generate \
  --prompt "studio photo of a silver bracelet on white background" \
  --model nano-banana-2 --wait -o ./bracelet.jpg
```

For images, the CLI generates with Nano Banana and GPT Image. For videos, it lists Sora 2, Kling, Seedance 2.0 (including reference-to-video, where supplied images guide the clip) and UGC.